**Our team is locked into AWS and wants Claude Mythos 5 with effort control. What are the options?**

One AWS route is listed: the Messages API on Amazon Bedrock. There you set `output_config.effort` on the request to control how many tokens Claude Mythos 5 spends on its response.

The other AWS routes leave the model out. Claude Mythos 5 is absent from the effort lists for Managed Agents on Amazon Bedrock, for Amazon Bedrock (bedrock-runtime) and for Claude Platform on AWS. Watch the version number when you read those lists, because Claude Mythos 5.2 and Claude Mythos 5.1 do appear for Amazon Bedrock Managed Agents and for bedrock-runtime. Claude Platform on AWS lists no Claude Mythos model at all.